**Our deploy tooling can either cancel the worker or `kill -9` it. For memory stores, is the difference worth caring about?**

Yes, choose cancellation. When a self-hosted Claude Managed Agents `EnvironmentWorker` (the Python, TypeScript or Go SDK worker) is cancelled mid-session, it skips the final sync, but it still uploads the memory files that changed and removes the store directories.

A killed worker performs no teardown whatsoever. Edits that had not yet synced are lost, and the store's directory stays behind under `/mnt/memory/`. Someone has to delete that leftover before the next session that attaches the same store, because the worker refuses a work item when anything already exists at the store's path.